**Raw data callbacks in the Zoom Windows Meeting SDK must stay light**

Raw data callbacks, such as `onRawDataFrameReceived`, are the functions through which the SDK hands raw meeting data to an application. The Zoom plugin's raw video capture guide quotes official documentation on them: "Do not perform heavy operations from within the raw data callbacks. This may cause delayed or lost data." The guide marks two operations to avoid there. Encoding to H.264 blocks the callback, and saving to the network is too slow.

```cpp
// DON'T: Heavy processing here
// EncodeH264(data);  // Blocks callback!
// SaveToNetwork(data);  // Too slow!
```